A news archive summarizes old articles in bulk from PHP, and its developer wants to switch on a pre-release capability for those jobs. He worries that he must relearn the interface, and he isn't sure where the opt-in belongs. For the Message Batches API, which submits many message requests as one batch, the Claude API PHP SDK offers a beta namespace. `$client->beta->messages->batches` has the same names as `$client->messages->batches`, and it takes a `betas:` argument on both `create()` and `resultsStream()`.

```php
$batch = $client->beta->messages->batches->create(
    requests: [['customID' => 'req-1', 'params' => [...]]],
    betas: $betas,
);

foreach ($client->beta->messages->batches->resultsStream($batch->id, betas: $betas) as $entry) {
    echo $entry->customID, ': ', $entry->result->type, "\n";
}
```

Here `$betas` is his own variable holding the betas that he opts into. His existing method names carry over unchanged.